Network controls that an organization has placed on `claude.ai`, `api.anthropic.com`, or `platform.claude.com` reach further than the Claude products they were first set up for. Those are the same endpoints that carry chat traffic from Claude's browser extension, so the controls take effect there as well. Admins on Team and Enterprise plans can therefore expect their existing rules for these hosts to cover chat in Claude in Chrome.